# The matter log row in the litigation-legal plugin

Anthropic's claude-for-legal repository on GitHub includes litigation-legal, a plugin for in-house counsel who manage a portfolio of matters. Its `/matter-intake` skill runs every new matter through the same questions so that the portfolio stays comparable. For each new matter, the skill appends one structured YAML row, following the log's schema, to this file:

`~/.claude/plugins/config/claude-for-legal/litigation-legal/matters/_log.yaml`

The example row in the skill is filled with sample data, and its top-level fields can be read in groups.

- **Identity:** `id`, `name`, `type`, `role`, `counterparty` and `jurisdiction`. The `id` is the matter's slug, a lowercase hyphenated name with the year at the end, such as `acme-v-us-2026`.
- **Position:** `status`, `stage` and `source`.
- **People and clearance:** `outside_counsel`, `conflicts` and `internal_owners`.
- **Assessment:** `risk`, `materiality` and `exposure_range`.
- **Hold and related work:** `legal_hold` and `related_matters`.
- **Dates and location:** `opened`, `next_deadline`, `last_updated` and `path`. The `path` field points to the matter's folder, in the form `matters/[slug]/`.

One of these fields depends on another. The `source` field records how the matter arrived, and `status` is derived from it. A matter that came in as `pre-suit-threat` or `demand-letter` is logged as `threatened`. Arrival by `complaint-served`, `subpoena` or `regulator-inquiry` makes it `active`. The value `internal-report` is the conditional case: it produces `threatened` by default, and `active` if a formal process has started.